**Design note: routing requests between Claude Opus 5.5 and Claude Opus 5.6**

An application on Claude Opus 5.5 can move most traffic to Claude Opus 5.6, yet two kinds of request may have to stay behind: those that need fast mode and batch jobs with very long output.

*Fast mode.* A request opts in with `speed: "fast"`, and Claude Opus 5.6 returns an error for it when fast mode isn't available for that request. The model has fast mode on Claude Models on Google Cloud (Anthropic managed) and Claude Models on Google Cloud (Google managed). Check availability before switching. Where it is missing, code coming from Claude Opus 5.5 or Claude Opus 5 either uses Claude Opus 5.5 or drops to standard speed.

*Microsoft Foundry.* Routing on this platform means choosing a deployment, because the deployment sets the speed. A `claude-opus-5-6` deployment serves standard-speed traffic, and an existing `claude-opus-5-5-fast` deployment is kept for fast mode.

*Long batch output.* On Claude Opus 5.5, the `output-300k-2026-03-24` beta header allows batch requests a `max_tokens` of up to 300,000. The same holds for Claude Opus 5, Opus 4.8, Opus 4.7, Opus 4.6, Sonnet 5.5, and Sonnet 5. Claude Opus 5.6 has no extended batch output, and a value above 128,000 fails even with the header.

| Request | Model or deployment |
|---|---|
| Batch, up to 128,000 output tokens | Claude Opus 5.6 |
| Batch, longer output in a single turn | Remains on Claude Opus 5.5 |
| Fast mode needed, unavailable on Claude Opus 5.6 | Claude Opus 5.5 |
| Fast mode on Microsoft Foundry | `claude-opus-5-5-fast` |